Moving an invoice-reconciliation assistant from direct Messages API calls to Claude Managed Agents went smoothly until the team noticed that its "declined" branch never ran anymore. The Python comparison had been carried over unchanged.

The two products shape the signal differently. On the Messages API, a refusal is a 200 response with `stop_reason: "refusal"`, so comparing `stop_reason` with a string works. Claude Managed Agents puts the marker one level down, in the `type` field of `stop_reason`. There, the refusal ends the turn and the `session.status_idle` event reports it.

```python
# Messages API
refused = stop_reason == "refusal"

# Claude Managed Agents
refused = stop_reason["type"] == "refusal" or (
    stop_details is not None and stop_details["type"] == "refusal"
)
```

The second form also reads `stop_details.type`, since in Claude Managed Agents either field can be the only sign of a refusal.